After finishing the quickstart for self-hosted Claude Managed Agents, a developer may open the server's web console and meet two limits. Entry requires **Continue with SSO** and the identity provider, and the quickstart's agent and session stay hidden from anyone who isn't an administrator. Both limits involve the server API key: the console doesn't accept it, and agents or sessions created with it appear only to administrators.